An IT administrator rolls out a new managed settings file for Claude Code. By the afternoon, engineers report that messages from their other sessions are being turned away, and a warning names managed settings.

The cause is a misspelled value for `crossSessionInbound`, the setting for cross-session messages, which must be `"accept"`, `"hold"`, or `"refuse"`. In managed settings, Claude Code treats an unrecognized value as `refuse`, the most restrictive of the three, and the warning says that cross-session messages are turned away until an administrator fixes it. Engineers who see it should ask the administrator, who sets a valid value or removes the key.

The same typo in a user, project, local, or `--settings` file behaves differently: the value is ignored, and messages can be held for the user's approval while it is present.